Merging subagents that always run together comes first in the plan used by Anthropic's single-agent-loop-kit. Folds follow, each turning a subagent into a skill and tools in the main agent. As-tool changes, where a kept subagent is called as a tool, come last. Within each of those groups, higher traffic goes ahead of lower, with one line per change. Should the person take the items in another order, that gets written down in the same place: the Worklist section of `skill/templates/PLAN.md`.